**Using my own key with Access Transparency left off**

*Access Transparency is currently off for our Claude Platform on AWS workspace. I figured it's an independent toggle, so I'd attach our KMS key now and decide on that setting separately. Fine?*

The two are linked. Attaching a customer-managed encryption key (CMEK) to a workspace on Claude Platform on AWS turns on Access Transparency for that workspace unless it's already on, and you can't turn Access Transparency off. The key attachment is permanent too, so treat both as one decision. There is also a prerequisite: the Compliance API should be on, and Anthropic should have approved your organization for Access Transparency. Otherwise, Anthropic can refuse to attach the key.